A product designer's handoff instructions load in Claude as expected, but every attempt to reach her team's task tracker fails.

Anthropic's "The Complete Guide to Building Skills for Claude" describes this symptom as "Skill loads but MCP calls fail." An MCP server is what supplies the tools that a skill calls for a service such as Linear or Figma. The first two items on the guide's checklist cover the connection and the credentials.

First, verify that the MCP server is connected. In Claude.ai, this is under Settings > Extensions > [Your Service], which should show "Connected" status.

Second, check authentication on three points:

- API keys are valid and not expired.
- Proper permissions/scopes are granted.
- OAuth tokens are refreshed.

The designer opens the settings page for her tracker, confirms the status, and then goes through the three authentication points in turn.